Three encryption key entries appear in the Claude Console of a company that makes a board-game rules helper: one tied to the live workspace, one tied to a workspace archived last year, and one that was registered but never attached. A developer tidying the list wants to know which can go.

These entries are records for customer-managed encryption keys (CMEK). Each points to a key that lives in the company's key management service (KMS). **Delete encryption key** in the Claude Console removes a record, and it is possible only while no workspace uses the key. Archived workspaces count, so the first two entries have to stay and only the never-attached one qualifies.

Deleting a record can't be undone. It is also a different action from deleting the key itself in the KMS.